**We run Claude Managed Agents through Amazon Bedrock. Should I switch to `multiagent_20261001` and add an advisor?**

Neither is available on Amazon Bedrock. There, the agent's `multiagent` field takes only the older `coordinator` type:

```json
{"type": "coordinator", "agents": [...]}
```

Advisor models, which an agent consults mid-turn, are also not offered on Bedrock.

With the `coordinator` type, your agent can delegate to the agents named in its `agents` list and to no others. That type can't start workflow runs either, so dynamic workflows, where the agent writes a program that runs many agents in phases in the background, aren't an option for a Bedrock agent. Keep the `coordinator` block for this deployment. The `multiagent_20261001` type is for use outside Bedrock, with the `managed-agents-2026-04-01` beta header.